**templates/settings.json in the Claude Code Migration Kit**

`templates/settings.json` is the configuration through which Anthropic's Claude Code Migration Kit bans expensive operations. Inside loops it denies mutating version control, the compiler and long-running test commands. The kit's CLAUDE.md says that being blocked by a denied command is the design working, so Claude should flag it and not route around it. One exception exists: a cheap typecheck, such as `tsc` or `go vet`, may be promoted into the loop per README Step 4. That swap is made by editing settings.json at a gate, never by routing around a live deny.